Not every internal service belongs behind a Claude Enterprise MCP tunnel. An MCP server qualifies only if it requires OAuth, and the single other permitted target is the server that handles authorization for it, if sign-in depends on that. To decide, ask two questions about that server. Is it located within your network? Does its source-IP allowlist block Anthropic? A yes to either means that OAuth sign-in through the tunnel needs a separate route to the authorization server.